# `key` and `hold_key` compared

The computer toolset in the Claude API's beta Messages reference has an action that presses a key and another that keeps a key down. They are named `key` and `hold_key`. Both describe the keystroke in a string field called `text`, and they differ in the numeric field that accompanies it.

| | `key` | `hold_key` |
|---|---|---|
| Effect | Presses a key or key-combination | Holds down a key or key-combination for a specified duration |
| Input type | `BetaComputerKeyInput` | `BetaComputerHoldKeyInput` |
| `text` | The key or key-combination to press | The key or key-combination to hold |
| Numeric field | `repeat` (optional, number or null) | `duration` (number) |
| What it counts | Times to repeat the key press | Seconds to hold the key |
| Limits | 1 to 100, default 1 | Maximum 300 |

**What they share.** The `hold_key` action uses the same key syntax as `key`. In that syntax a "+" joins modifiers to a key, which gives strings such as "ctrl+s", "alt+Tab" and "ctrl+shift+Escape".

**Where they part.** With `key`, the number is a count. Leaving `repeat` out gives a single press, because the default is 1, and the most that one input can ask for is 100. With `hold_key`, the number is a length of time in seconds, and it cannot exceed 300. The `repeat` field is marked optional, while `duration` is not.

These two inputs show the contrast. The first presses Tab four times, and the second holds Tab down for four seconds.

```json
{ "text": "Tab", "repeat": 4 }
```

```json
{ "text": "Tab", "duration": 4 }
```